**New here. When should a tool be stricter than the rest of my agent's tools?**

Start from what the setting does. In Claude Managed Agents (beta), each tool's permission policy tells the server to allow a call, to hold it until you approve, or to evaluate it. The evaluating policy, `auto`, is the recommendation for most tools. Move a particular tool to `always_ask`, which holds its calls for approval, in two situations. The first is when the tool changes something outside the sandbox and you have no way to undo that change. The second is when text you didn't write, meaning end-user text that you relay or text inside a tool result, shouldn't be enough to make the tool run.